Trend 5 of Anthropic's 2026 Agentic Coding Trends Report is titled "Agentic coding expands to new surfaces and users." One of its predictions is that language barriers will disappear as support extends to less-common and legacy languages like COBOL, Fortran and domain-specific languages. The report expects this to enable maintenance of legacy systems and to remove adoption barriers for specialized use cases.